Suppose a charity has switched Claude on in its organization-wide Slack defaults, while its volunteers' workspace stores its own off setting. The charity's technology lead wants to know which one counts. According to the documentation for `anthropic_beta_claude_tag_slack_workspace`, a data source of the Anthropic Terraform provider, the nearest settings level that sets a value decides it. A settings level is a place a value can come from; `sources.enabled` lists levels such as `slack_default`, `slack_workspace` and `slack_channel`.

The nearest-level rule governs four settings: `settings.enabled` (whether Claude is on), `settings.environment_id`, `settings.guest_policy` and `settings.model`. To see the outcome, the lead sets `include_inherited = true`, reads `settings.enabled` for what applies in the workspace, and reads `sources.enabled` for the level that decided it.